**Why an unsourced tolerance is blocked**

A tolerance that cannot be traced to any reference amounts to an inference. The risk is that the inferred value gets built into a price and then becomes a contractual commitment for the plant. To stop that from happening, Claude blocks any specification on the intake form that lacks a source reference. The rule is one of the edge cases in `quote-build`, the make-to-order quoting skill in Anthropic's Claude for Manufacturing plugin.